**Since enabling the egress gateway, pods that I'd blocked can reach the self-hosted Claude Managed Agents API on 8400. My NetworkPolicy hasn't changed. What happened?**

The server chart's upgrade added a second network policy over the servers' pods, and it admits every source on port 8400. Kubernetes network policies add up: a connection gets through if any one of them admits it, so your limit stopped working. To keep your own limit, add this setting to the `egressGateway` block in `cma-server-values.yaml`:

```yaml
egressGateway:
  ownAPIPortPolicy: true
```

Your policies must then allow these sources on 8400:

- Your clients or load balancer
- Sandboxes and the dispatcher in the `cma` namespace
- Pods labeled `anthropic.com/role: environment` in the `cma-server` namespace

With this setting, a Prometheus scraper on port 9464 also needs an allowance in your own policies.